**Q: Claude triaged my Outlook inbox and found the urgent stuff. Now how do the replies get written and sent?**

Ask Claude to draft them as a follow-up, then copy the drafts into your inbox yourself. Claude bases each reply on the email thread and on relevant documents it can reach through the Microsoft 365 connector. Tell it which emails to answer and what each response should accomplish. For instance: "Draft three responses. To Finance, confirm I'll send the Q3 budget variance data by end of day Tuesday and apologize for the delay. To Legal, confirm the vendor agreement will be signed by Tuesday 3 PM. To IT, approve the contractor's staging access."